Proactivity is the Claude Tag capability that lets Claude reply without being tagged. The Claude Academy course "Introduction to Claude Tag" covers it in the lesson "Proactivity: let Claude reply without being tagged". It is the second lesson in the part "Shape how Claude works in your channels", placed after the lesson on memory and instructions and before the lesson on putting recurring work on a schedule.